**Once Claude finds the standard in the check-for-understanding skill, what does it keep? I'd guess it rewrites the wording in plainer language.**

It does not rewrite it. After resolving a math standard through the Learning Commons Knowledge Graph, the k12-check-for-understanding skill (anthropics/k12-teacher-skills) has Claude store three things. The first is the verbatim statement of the standard, which goes in the meta block and is never paraphrased. The second is the standard's code. The third is the `caseIdentifierUUID`, the identifier that every later Knowledge Graph call in the skill takes as input. The skill also has Claude confirm that the resolved standard matches what the teacher asked for.